A narrow query like "PostgreSQL migration Q2 timeline decision" might return too few results. It can be widened in three steps: first to "PostgreSQL migration", next to "database migration", and at its broadest to just "migration". Each version is less specific than the one before it. This four-line sample is how the `search-strategy` skill illustrates query broadening for Claude in the enterprise-search plugin, published in the anthropics/knowledge-work-plugins repository on GitHub.